**`slack/manifest.yaml` in the daily-brief quickstart**

`slack/manifest.yaml` defines the Slack app used by daily-brief, the Claude Managed Agents quickstart in anthropics/claude-quickstarts that reads Slack channels and GitHub pull requests and posts one short brief each weekday morning. The app has two scopes (Slack permissions): `channels:history` and `chat:write`. Those two do not cover private channels. Reading private channels requires adding `groups:history` to the manifest, and the quickstart's README advises reading its security notes before doing so.